A mobile developer on a fitness app has a fix for a crash. Her reviewer wants proof that it works and that nothing nearby broke, and she still has the write-up to do.

Anthropic's article "Fix software bugs faster with Claude," dated October 28, 2025, says Claude Code, its command line tool for agentic coding, generates and runs tests to verify that a bug is resolved and surrounding behavior remains stable. The suggested prompts are "Write a test that reproduces this bug," "Generate integration tests for this fix" and "Run the test suite and show me what changed."

After the tests pass, she can enter this prompt:

```
> Commit these changes and open a PR
```

According to the article, Claude Code then generates descriptive commit messages, writes clear pull request (PR) descriptions, and links changes and tests.